**Design note: a message builder that appends system messages safely**

This note describes how a Python application assembles Claude Messages API requests that contain mid-conversation system messages, meaning entries in `messages` with `"role": "system"`. Such an entry takes a string or content blocks as `content` and affects the conversation from where it appears.

The basic call with the Anthropic Python SDK, including automatic prompt caching, has this shape:

```python
history = [
    {"role": "user", "content": "Review process() in utils.py."},
    {"role": "assistant", "content": "Consider a generator for large inputs."},
    {"role": "user", "content": "Now review the calling code."},
]

client = anthropic.Anthropic()
response = client.messages.create(
    model="claude-opus-5-6",
    max_tokens=1024,
    cache_control={"type": "ephemeral"},
    system="You are a code review assistant. Be concise.",
    messages=history + [{
        "role": "system",
        "content": "From now on, every suggestion must include explicit type annotations.",
    }],
)
```

The builder separates two kinds of system message.

*Messages with content* hold `text`, `tool_addition` or `tool_removal` blocks. The builder adds one only when the last entry is a `user` turn, tool results included, or an `assistant` turn ending in a server tool result. Afterward it either sends the request with that message last or places an `assistant` turn right behind it. Pending notices are held while a `tool_use` block awaits its `tool_result`, because the API answers that placement, and any other disallowed one, with a 400 error.

*Effort-only messages* have empty `content` and set just `output_config.effort`, a beta feature that changes the effort level mid-conversation. Any turn may precede them, but they go after all previously sent messages.

When both kinds end up side by side, the builder validates the whole run against the content rule, since the API judges consecutive `system` messages together.